"The key is back," says a message from the infrastructure team at a theme park. The developer who looks after the park's Claude Enterprise plugins wants a short checklist to confirm that the earlier trouble is over.

Once a customer-managed encryption key is restored, the Plugins API effects of its outage clear. Her checklist has four items:

1. Read a version. The five encrypted fields, `display_name`, `description`, `manifest_version`, `release_notes`, and `components`, are returned again instead of the outage's `null`.
2. Download an archive from `GET /v1/organizations/plugins/{plugin_id}/versions/{version}/content`.
3. Repeat the refused change of served version, the version that members receive, with `POST /v1/organizations/plugins/{plugin_id}`.
4. Resend the delete of the library-marketplace plugin that returned `400 cmek_key_disabled` and was therefore not deleted.

These requests stop failing because of the key. Unrelated errors, such as `scan_failed` for a version that its content scan blocks, can still occur.